**Data that the host reads by URI**

Some data on a Model Context Protocol (MCP) server is meant to be read, with no function call involved. The server gives each piece a URI, and the host looks through what is on offer and picks which pieces to bring into context. The choice sits with the host application, whereas with a tool it is Claude that decides when to make the call. MCP's name for this URI-identified, readable data is a resource, as explained in the `resources-and-prompts.md` reference of the `build-mcp-server` skill in the `mcp-server-dev` plugin.